"The path to an AI-native SDLC", Anthropic's December 17, 2026 article, recommends starting with a repository where it is easier for Claude to act with full context. Its example is a repo with a corrected and merged repo map and a short, shared CLAUDE.md file. The team should be able to track all sessions there so it can produce evals, meaning test cases that define correct results, to iterate downstream. Claude should also be able to connect to the tools the coding team uses, whether internal tools or third-party plugins.